# Two engineers on the code around the tool runner

*A conversation about a Python service that runs the beta browser toolset through the tool runner in Anthropic's SDK.*

**Mira:** I'd like browser actions to begin sooner. Right now the runner holds a turn's calls until Claude's response is finished.

**Tom:** That's the default. Early start lets a browser or computer call begin while the response streams. Pass both `stream=True` and `run_tools_eagerly=True`. In TypeScript, they're `stream: true` and `runToolsEagerly: true`.

**Mira:** Does my loop change?

**Tom:** Yes. With `stream` on, each iteration over the runner hands you a stream instead of a message. Also look at that `break` you use when a user cancels.

**Mira:** Breaking out won't cancel the action?

**Tom:** Not one that has started. It still happens, and Claude never reads the result. A response cut off at `max_tokens` leaves you in the same position.

**Mira:** What else can end a run on my side?

**Tom:** `ToolsetUsageError`. The SDK raises it for a configuration error, for misuse of the SDK during a call, for a call after `close`, and for an exception in the driver's state report. Claude sees nothing of it. The runner doesn't catch it, and neither does `tool_result`, so it lands in whatever code called them.

**Mira:** Remind me what the state report is.

**Tom:** It's the driver's `_browser_state` method, `browserState` in TypeScript. It runs after each call that returns a result, refused and failed ones too. It lists every open tab, with exactly one active whenever any are open.

**Mira:** If it can't reach the browser, it could raise `ToolError` and let the run continue.

**Tom:** That works in a member, but from the state report even a `ToolError` makes the SDK raise `ToolsetUsageError`, and the run stops.